Self-hosted sandboxes in Claude Managed Agents (beta) cannot yet use the `environment_variable` vault credential type. That type normally leaves an opaque placeholder in the sandbox and substitutes the real secret when a request goes out. Developers running a self-hosted sandbox can reproduce the effect by operating a proxy of their own, one that replaces placeholder values with the real secrets at egress.